**Team is split on whether our onboarding artwork looks too much like Claude Code. Who settles it?** *Product runs on Claude Managed Agents. We've argued about it for a week.*

Ask Anthropic's sales team. It is the contact for questions about branding compliance from partners integrating Claude Managed Agents, which is in beta, and you can reach it at https://www.anthropic.com/contact-sales. The relevant rules are that Claude Code-branded ASCII art and visual elements that mimic Claude Code are not allowed, and that your product should maintain its own branding and not appear to be Claude Code, Claude Cowork, or any other Anthropic product. When your team can't tell which side of those rules a design falls on, the sales team is where the question goes.